`commerce-ui-tools` is a skill in Anthropic's commerce-builder plugin for Claude Code, kept in the anthropics/commerce-agents repository. Its rules cover four topics: presentation tools, server-side enrichment, the event stream, and adding a component. A second skill in the same plugin, `commerce-trust-safety`, holds the rules for fencing, provenance and caps, identity, gate state, memory writes, and adversarial cases.